Subscribers are quietly leaving a meal-kit service, and its retention analyst wants to know which customers are likely to cancel next. He would also like to see what kinds of customers the business has.

The Faraday connector lets Claude model behavior inside his account on Faraday, the customer context platform. It covers three things. Claude can train Outcomes, which are propensity models for churn, conversion, LTV (lifetime value) and lead scoring. It can discover Persona Sets. It can also build Recommenders.

For the cancellation question, the analyst asks Claude in natural language to train a churn Outcome. For the second question, he can ask it to discover Persona Sets. The connector's tools include `create_outcome`, `create_persona_set` and `create_recommender`.